File check behavior stays constant under zero data retention and under customer-managed keys. A file check is the Inference hooks feature, in beta for Claude Enterprise organizations, that sends details of a claude.ai upload to an organization's AI security server, which can allow or deny the file before it's stored or reaches Claude. Neither arrangement changes how the check works.